Users phrase requests in their own words, and a tool is easier for Claude to discover when its description contains those words. Vague names and thin descriptions give a search little to match. Related tools benefit from a common start to their names too: if every Slack tool begins with `slack_` and every GitHub tool with `github_`, a whole service turns up in one search. Clear wording, user-matching keywords and consistent prefixes are the recommended ways to prepare a catalog for the Claude API tool search tool.